**Using the server that GitHub already runs**

Marcus administers Claude Desktop on third-party inference for a games studio whose projects are on github.com. The studio already issues GitHub tokens to its staff, and he would like Claude to use a service that GitHub operates.

The remote GitHub connector does this. GitHub hosts a copy of its github-mcp-server, and Claude Desktop connects to it as a standard remote entry in the `managedMcpServers` setting:

```json
{
  "name": "GitHub",
  "url": "https://api.githubcopilot.com/mcp/",
  "transport": "http",
  "headersHelper": "/opt/org/bin/github-token"
}
```

Authentication uses a GitHub personal access token, supplied by the `headersHelper` executable. The token travels only in request headers sent from the user's device. Before rolling out, Marcus should check the endpoint URL, the supported authentication methods and the token scopes that his tools need against GitHub's github-mcp-server documentation, which is the source of truth for the hosted server.